**Three review templates compared**

The `performance-review` skill in the human-resources plugin of Anthropic's anthropics/knowledge-work-plugins repository defines three templates, which differ in scope and in what they ask the writer to judge.

| | Self-assessment | Manager review | Calibration prep |
|---|---|---|---|
| Covers | The writer's own period | One employee | A manager's team |
| Rating | Each prior goal is Met, Exceeded or Missed, with evidence | Overall Exceeds, Meets or Below Expectations | A proposed rating per employee |

The self-assessment has six sections: Key Accomplishments, Goals Review, Growth Areas, Challenges, Goals for Next Period and Feedback for Manager. It wants the top 3-5 accomplishments, each broken into situation, contribution and measurable impact, and it asks that next period's goals be specific and measurable.

The manager review follows its overall rating with a 2-3 sentence summary. Key Strengths come with specific examples and Areas for Development with specific, actionable guidance. Goal Achievement and Impact and Contributions come next. The Development Plan is a table that pairs each skill with a current level, a target level and the actions to get there. The last item, the Compensation Recommendation, is a justified choice among promotion, equity refresh, adjustment and no change.

Calibration prep, which readies a team's ratings for group discussion, also has six sections. Team Overview tabulates employee, role, level, tenure, proposed rating and notes. Rating Distribution, Calibration Discussion Points, Promotion Candidates and Compensation Actions follow, and Manager Notes closes the document with context such as team changes, org shifts and project impacts.